Owen, a systems administrator, is connecting Claude Code to his company's Microsoft Foundry resource. He pasted the whole web address into the setting meant for the resource's name, and Claude Code refused it.

Claude Code locates a Microsoft Foundry resource through one of two environment variables. `ANTHROPIC_FOUNDRY_RESOURCE` takes only the resource name, and Claude Code refuses a URL or host name in it. `ANTHROPIC_FOUNDRY_BASE_URL` is the alternative and takes the full base URL. Owen can fix his setup in either way:

```bash
# Option 1: resource name only
export ANTHROPIC_FOUNDRY_RESOURCE="my-resource"

# Option 2: full base URL
export ANTHROPIC_FOUNDRY_BASE_URL="https://my-resource.services.ai.azure.com/anthropic"
```

One of the two has to be present: `ANTHROPIC_FOUNDRY_RESOURCE` is required if the base URL is not set. If Owen picks the second option, he also clears the URL he pasted into the resource variable.